The official Java SDK for the Model Context Protocol (MCP), kept in the GitHub repository modelcontextprotocol/java-sdk, is classified as Tier 2 in the 2026-07-28 MCP documentation. No other official MCP SDK sits in that tier. Tiers classify the SDKs by feature completeness, protocol support and maintenance commitment. Like every official MCP SDK, the Java one can be used to build both MCP servers and MCP clients.